# Config review: handing sends to Auto mode in the local Microsoft 365 connector

An administrator wants Auto mode's safety classifier, rather than the user, to decide on mail sends and calendar changes that Claude makes through the local Microsoft 365 connector in Claude Desktop. By default, Claude asks before each call to a send tool (the eight tools that send mail, create or update events, and post in Teams), `outlook_delete_event`, `outlook_respond_to_event`, or `outlook_set_vacation`. The proposed change to the connector's entry:

```json
{ "toolPolicy": { "outlook_*": "allow" } }
```

**Comment 1: this won't work for sends.** In Claude Desktop 18.57950.1 or later, a wildcard or `"*"` `allow` resolves to `ask` for send tools, so the prompts remain. List exact names, and only the tools you want this for:

```json
{
  "toolPolicy": {
    "outlook_send_mail": "allow",
    "outlook_create_event": "allow",
    "outlook_delete_event": "allow",
    "teams_send_chat_message": "allow"
  }
}
```

**Comment 2: where is it delivered from?** For send tools, the `allow` counts only from device management, a bootstrap server that device management names, or the Enterprise Admin Console.

**Comment 3: confirm `autoModeEnabled`.** Tasks offer Auto mode only when this key is `true`. Without it, the revised policy removes the prompt and leaves the calls unchecked.

**Comment 4: the effect is wider than Auto mode.** Tasks in Manual or Accept edits, and every Chat conversation, will call these tools with neither a prompt nor a classifier check. That is true for every user who receives the entry.

**Comment 5: mods.** A mod's own calls to an allowed tool also run unprompted and unchecked, even in Auto mode.